> To save time, could I start the custom tool while the approver is still thinking, then send everything together? And what do I send on a denial?

Don't start early. For a Claude Managed Agents (beta) `agent.custom_tool_use` event whose `evaluated_permission` is `ask`, the decision goes out first:

```python
{
    "type": "user.tool_confirmation",
    "tool_use_id": event.id,
    "result": "allow" if allowed else "deny",
}
```

On a denial you stop there: the tool isn't run and no result follows. On approval, run the tool and then send its output:

```python
{
    "type": "user.custom_tool_result",
    "custom_tool_use_id": event.id,
    "content": [{"type": "text", "text": result}],
}
```

In Python, each payload goes in the `events` list of `client.beta.sessions.events.send(session_id, events=[...])`. Both reference `event.id`, but the key differs: `tool_use_id` for the confirmation and `custom_tool_use_id` for the result.